**Q: My handler should log sandbox-initiated tool calls separately. What do I match on in a Claude API response if I run `code_execution_20260521`?**

Look at the `caller` field on the response's `tool_use` block. It identifies which caller called the tool, so it separates calls that the model made itself from calls made by code running in the code execution sandbox (programmatic tool calling).

For sandbox calls, match on `code_execution_20260120`. Response blocks always use that tag for a code execution caller, regardless of which code execution tool version the request declared. A check for `code_execution_20260521` would miss your sandbox calls even though that is the version in your `tools` array, and a check for `code_execution_20260120` keeps working under both versions.